**Listing remote sessions through the Compliance API gives me a 403 with `organization_compliance_restricted`. Which organization is blocking it, and do I still get the others' sessions?**

The error doesn't name the organization, and no sessions are returned, so there is no partial result. `GET /v1/compliance/apps/sessions/remote` responds with 403 and the `error_code` `organization_compliance_restricted` in `error.details` when an organization's compliance settings do not allow its remote sessions (Cowork sessions in Anthropic-managed cloud environments) to be listed through the Compliance API.

The restricted organization can be any organization that the request covers, or the key's own organization. A request without `organization_ids[]` covers every child organization that the key may read.